**Curious about the AWS side: when a schedule launches my Claude agent and no person made the call, whose identity creates the session?**

On Claude Platform on AWS, each run of a scheduled deployment (a beta Claude Managed Agents feature that starts agent sessions on a cron schedule) creates its session as an IAM role in your own AWS account. You name that role in the agent's `execution_identity` field when you create the agent:

```json
{"type": "aws_role", "role_arn": "arn:aws:iam::123456789012:role/example-role"}
```

Replace the sample ARN with your role's ARN. The field is mandatory for scheduling on this platform: creating a deployment for an agent that lacks it returns a 400 error.